"Launch a pilot" is step two in the three-step approach to enterprise AI transformation found in Anthropic's Enterprise AI Transformation Guide. After laying the foundation, enterprises launch pilots that have been carefully selected. The guide gives these pilots two jobs at once: they demonstrate value quickly, and they build expertise while doing so.